**Why is the same log line printed three times?**

*My run of the Claude Cookbook's expense agent printed an identical "[PTC] Tool called…" message three times in a row. I took it for a duplicate-logging bug. Is it?*

That output is expected. The Python agent in the cookbook's Programmatic Tool Calling (PTC) example, published November 24, 2025 and using claude-sonnet-4-6, detects tool calls that originate from code Claude wrote for the code execution environment. It logs each one as "[PTC] Tool called from code execution environment: <tool name>", once per Tool Use block in the Claude API response. When the script looked up budgets for three employees, the log read:

```
[PTC] Tool called from code execution environment: get_custom_budget
[PTC] Tool called from code execution environment: get_custom_budget
[PTC] Tool called from code execution environment: get_custom_budget
```

The lines match because they show only the tool name. The three calls had different `user_id` inputs.